Will the agent open pull requests or clone private code? In a Claude Managed Agents (beta) session, either task calls for a GitHub token with the `repo` scope. If the agent only reads or files issues, the answer depends on visibility: private repositories still need `repo`, while `public_repo` is the alternative scope. Whatever the task, keep the token at the minimum required permissions and avoid one with wide access to your GitHub account.